# Configuration review: network settings for Claude Code on Bedrock

A teammate submitted this shell snippet for machines that run Claude Code against Bedrock through a company proxy:

```bash
export ALL_PROXY=socks5://proxy.example.com:1080
export NODE_EXTRA_CA_CERTS="$HOME/certs/company-bundle"
```

**Line 1: change requested.** Claude Code requires its proxy setting, `HTTPS_PROXY` or `ALL_PROXY`, to be an http or https URL. A `socks5://` address is neither, and the matching message is `The proxy setting (HTTPS_PROXY or ALL_PROXY) is not an http or https URL`. Suggested form:

```bash
export ALL_PROXY=http://proxy.example.com:8080
```

If testers then report `Timed out connecting through the proxy`, the proxy configuration is still the place to look.

**Line 2: verify the file.** This variable names the file of custom certificate authority (CA) certificates. A partly readable bundle produces `Claude Code used only the certificates that it could read in full from the NODE_EXTRA_CA_CERTS file`. A bundle with nothing readable produces `Claude Code ignored all of the NODE_EXTRA_CA_CERTS file: it holds no certificate that Claude Code can read`.

**Test notes.** Watch for these network errors during the rollout:

- Certificate failures: `unable to get local issuer certificate`, `Self-signed certificate detected`, `SSL certificate verification failed`, or an SSL certificate error carrying `NAME_CONSTRAINTS_WITHOUT_SANS`, `UNSUPPORTED_CONSTRAINT_TYPE`, `PERMITTED_VIOLATION` or `EXCLUDED_VIOLATION`.
- A wrong streaming type: `Bedrock streaming response has content-type "..."; expected "application/vnd.amazon.eventstream"`. Bedrock streams must arrive as `application/vnd.amazon.eventstream` for Claude Code to avoid this error.